**Briefing: Claude's 28 security and compliance integrations**

Anthropic announced 28 integrations that connect Claude to the security and compliance tools an organization already runs. The announcement appeared in the Claude changelog under the title "Introducing integrations with 28 security and compliance tools." The count of 28 includes integrations that were not fully released, since some were in preview or coming soon when the entry was published.

*Purpose.* The changelog states the goal in one line: "New Compliance API integrations let IT and security teams govern Claude like the rest of their stack." The entry is listed for two account types, Enterprise and API.

*Tool categories.* Anthropic named four categories as examples of what the integrations cover:

- DLP (data loss prevention)
- SIEM (security information and event management)
- identity
- eDiscovery (electronic discovery)

The announcement introduces these four with "such as," so they are examples and should not be read as a complete list.

*Common foundation.* Every one of the 28 integrations is built on the Claude Compliance API. That API provides programmatic access to two kinds of data. One kind is conversation content, and the other is activity events. A DLP integration and an identity integration fall in different categories, but both are built on this same API.